**Safe repeat calls**

A safe repeat call is a second invocation of an async tool that does not start the work again. It matters on the Claude API because, in rare cases, Claude calls the same tool again and does not use the late result (the output delivered after the call's first answer). When another run would cost money or change something, the tool's handler can return the job that is already running, or the stored result of that job.